Forty functions, each documented with several paragraphs of copied internal notes, are wired into a wedding-planning assistant. The developer treats those notes as free configuration and is surprised that even "Is the venue confirmed?" shows a large input count.

On the Claude API, tool definitions are part of the input. Every name, description and schema in the `tools` parameter counts as input tokens of the request that carries it. All the text in this Python definition is billed that way:

```python
tools = [
    {
        "name": "get_venue_status",
        "description": "Get the booking status of a wedding venue.",
        "input_schema": {
            "type": "object",
            "properties": {
                "venue": {"type": "string", "description": "Venue name"}
            },
            "required": ["venue"],
        },
    }
]
```

The developer should count all forty definitions when estimating cost, and should treat padding in descriptions as tokens paid on each request that includes them.